People, not Claude, take the outbound and filing steps at the end of a root-cause investigation in Claude for Manufacturing. The quality owner files the 8D (eight-discipline corrective action report), and no system of record receives a write-back from the investigation. The pack for the customer is only drafted and passed to someone, and review of its redaction diff has to happen before anything leaves, which is the gate that closes the workflow the plugin calls Chain 2. These limits are set in the `root-cause-capa` skill.